A support engineer, Fatima, maintains a help bot for her company's software. The bot should read pages from the official product docs, yet users keep pasting links to an outdated fan wiki. She currently checks each pasted link with her own string-matching code.

The web fetch tool in the Claude API has domain lists built in. In the beta Messages endpoint, `web_fetch_20250910` accepts two optional arrays of strings. `allowed_domains` is the list of domains to allow fetching from, and `blocked_domains` is the list of domains to block fetching from.

To name the docs site as the allowed place to fetch from, she writes:

```json
{
  "type": "web_fetch_20250910",
  "name": "web_fetch",
  "allowed_domains": ["docs.example.com"]
}
```

If her only concern were the wiki, she could instead write `"blocked_domains": ["wiki.example.net"]` to block fetching from that domain.